HTTP isn't the only route to Anthropic's Safety Cases. Besides the beta Safety Cases API in the Compliance API, Anthropic can write cases to a bucket in your own cloud account, and you can read and respond that way. Code that handles both forms can reuse field names, with care at the edges: `schema_version`, `transcripts[].object_key`, and `derived_data_object_keys` exist only in the bucket version, while `type` and `organization_id` exist only in the API. The bucket versions are called Safety Case files.